A junior associate receives a quarterly note with all the graphs piled in a separate folder and a plain list of documents at the back. She wonders what the finished version is supposed to contain. The earnings-analysis skill in Anthropic's anthropics/financial-services repository gives three instructions to Claude for the DOCX earnings update report. All 8-12 charts, which an earlier phase of the workflow generates, are embedded throughout the report. Between 1 and 3 summary tables are added. A complete sources section is included, with clickable hyperlinks. Measured against those instructions, her draft needs the charts moved into the body of the document, a count of its summary tables to confirm there are one to three, and a sources list in which each entry can be clicked.